Unexpected demand met Graphite's launch in October 2024, and the company's rate limits were quickly scaled up to meet customer needs with help from Anthropic. Graphite, whose code reviewer runs on Claude, also received advice on evaluation frameworks and implementation strategies over a dedicated Slack channel. Anthropic's customer case study on Graphite records that this guidance came from Anthropic's team.